Leaving out `agent_identity.wag.authorization_servers` has two effects on a self-hosted Claude Managed Agents server: it accepts no new vault credential of type `wag`, and calls under an already stored one fail. The setting is file-only and lists the OAuth authorization servers to ask for an agent's access token. It is one of three pieces that workload authorization grants depend on. The other two are the agent identity settings and entries in `mcp.allowed_hostnames`, which names the MCP servers that the server can connect to.